A cycling-route planner's agent talks to three hosts: an elevation service that needs an API key, a trail directory, and the company's own site. Having narrowed the sandbox to those three, the developer considers networking finished. The elevation key, though, is meant for only one of them.

In Claude Managed Agents (beta), `limited` networking is recommended at two separate levels. On the cloud environment, set `networking.type` to `limited` and list in `allowed_hosts` only the hosts the agent needs, which here means all three. On each environment variable credential kept in a vault, set that credential's own `networking` to `limited` with only the hosts the key is for, which here means the elevation service alone.

Also set the credential's `injection_location` to request headers only. Environment variable credentials are not available with self-hosted sandboxes, where traffic limits belong in your own firewall.